**HireOtto Marketing Skills: An Overview of the Plugin**

HireOtto Marketing Skills is a plugin in the Claude marketplace, made by HireOtto. It supplies marketing workflows for five Google and LinkedIn products: Google Ads, LinkedIn Ads, GA4 (Google Analytics 4), Search Console and Google Tag Manager. The plugin includes nine marketing skills.

According to HireOtto's listing, a user of the plugin can review campaign performance, budget pacing, account health, organic rankings and conversion tracking. These reviews run on live authorized data, which arrives through MCP (Model Context Protocol) connectors that HireOtto hosts.

The plugin includes four connectors, and each connects to its own HireOtto host:

| Connector | Connects to |
|---|---|
| Hireotto Ga4 | ga4.hireotto.com |
| Hireotto Google Ads | googleads.hireotto.com |
| Hireotto Linkedin Ads | linkedinads.hireotto.com |
| Hireotto Tag Manager | tagmanager.hireotto.com |

The host names follow one pattern. A short product name comes first, such as `ga4` or `tagmanager`, and `hireotto.com` follows it.

In the marketplace, the plugin appears under two categories, Marketing and APIs. Its developer tier is Verified. Verified plugins come from developers whose identity Anthropic has verified, so the label is a statement about the identity of the developer, HireOtto.

The plugin therefore has two kinds of parts. The four hosted connectors supply the live authorized data, and the nine skills define the marketing work, such as a performance review or an account audit.